An approval policy for Claude Enterprise has to produce a number, because a member's spend limit increase request never states how high the limit should go. If the policy settles on $600.00 in a USD-billed organization, convert it to cents and write it as a string, `"60000"`. That figure is the member's new limit, and it goes in `amount` on the Spend Limits API's approve call. In the Python SDK, with an Enterprise Admin API key holding `write:spend_limits`:

```python
import anthropic

client = anthropic.Anthropic()

client.beta.organization.spend_limits.increase_requests.approve(
    "slir_01AbCdEfGhIjKlMnOpQrSt", amount="60000"
)
```